**`rows` on a Claude Code mod's `Input`**

`rows` was added to the `Input` element available to mods in Claude Code 2.1.301 (October 15, 2026). It gives the mod a text field of several lines in the terminal. In that field, Enter submits the text. A new line is started with Shift+Enter, or by typing a backslash before pressing Enter.